**Briefing: who attended the Claude SMB Tour and what they asked for**

**Purpose.** Lina Ochman, Head of U.S. SMB at Anthropic, wrote on September 10, 2026 that small businesses account for 44% of U.S. GDP and close to half of private-sector employment, while most AI tools and training target large companies and venture-backed startups. She said that Anthropic, as a public benefit corporation, sees part of its job as getting frontier AI to small businesses and entrepreneurs on the Fortune 500's timeline.

**Format.** The Claude SMB Tour took place in the six weeks after the launch of the Claude for Small Business plugin. Anthropic ran it with Tenex, its build partner. Workshops were free and lasted half a day, combining AI fluency training with a hands-on Claude Cowork session where roughly 100 owners automated something real in their own business.

**Locations.** Ten stops: Chicago, Tulsa, Dallas, Hamilton Township (New Jersey), Baton Rouge, Birmingham, Salt Lake City, Baltimore, San Jose and Indianapolis.

**Attendance.** More than 1,000 owners and operators came through. Companies with 5 to 50 employees made up 80% of registrants, weighted toward construction, manufacturing, logistics, trades and the professional services firms serving those industries.

**Demand.** Asked what they wanted AI to do, registrants mostly described operations. Roughly two-thirds of requests concerned running the business and one third concerned growing it. Setting marketing work aside, reporting was the single most common use case.

**Ochman's reading.** Her first lesson from the tour was that AI levels the playing field for non-technical entrepreneurs and their employees. The pattern that surprised her most was how many people without a software background were building tools fitted to their own pain points.